Each regional office of a cinema chain buys Claude through a different provider, and head office wants one showtime-and-reviews assistant with live internet lookups everywhere. The developer needs to know what can be promised in each place.

The web search tool is stable on five platforms: the Claude API, Claude Platform on AWS, Claude Models on Google Cloud (Anthropic managed), Claude Models on Google Cloud (Google managed) and Microsoft Foundry. The Google-managed and Microsoft Foundry listings are limited to the basic `web_search_20250305`.

Dynamic filtering, where Claude runs code to trim results before they reach the context window (`web_search_20260209` and later), has narrower reach: the Claude API, Claude Platform on AWS, Anthropic-managed Google Cloud, and Microsoft Foundry deployments hosted on Anthropic. It is available with Claude 4.6 and later models and Claude Mythos Preview. A tool entry shared across all five offices should therefore use the basic version:

```json
{"type": "web_search_20250305", "name": "web_search"}
```